A Go service that writes podcast show notes assumes that every cut-off Claude response can be continued, and it fails when there is nothing to continue with. The developer needs a dependable signal for that case.

Under Resumable Messages, a Claude Messages API beta (header `resumption-2026-10-08`), a turn continues with a resumption token, but a stop doesn't always have one. At `max_tokens`, `server_timeout`, or `pause_turn`, a stop with no token has a `resumption` field of type `unavailable` inside `stop_details`. The names vary by SDK language:

| SDK | Outer field | Inner field |
|---|---|---|
| C#, Go | `StopDetails` | `Resumption` |
| Java, PHP | `stopDetails` | `resumption` |

The Go service should read `Resumption` in `StopDetails` before it builds a resuming request. When the type is `unavailable`, it takes a separate path for turns with no token.